A dietitian has one well-formed idea, how to read a food label in five steps, and wants it published as a set of swipeable cards. He has never planned such a post and needs something a freelance designer could work from.

The social-carousel-storyboard skill addresses this job. It belongs to the Social Posts Skills - Automations.app plugin in the Claude marketplace, and its listing describes it as turning a coherent concept into an accessible multi-card organic social carousel. A carousel is a post made of several cards viewed in sequence. According to the listing, the result has four parts: a narrative, slide copy, layout notes and a handoff. The starting point matters, since the skill works from a concept that already holds together, which the dietitian's five-step idea does. The layout notes and handoff are the parts his designer would pick up.